The Development Partner Program, Anthropic's optional program for sharing Claude Code sessions, can't currently be joined from the Claude Console by accounts on prepaid billing. A prepaid-billing organization that joined earlier can still use the Console to leave. Once it has left, it can't rejoin from the Claude Console, and the data it shared previously is retained for up to two years.